**My React app works but feels sluggish when people use it. Is there a Claude plugin aimed at that?**

Yes. Smooth UX, a plugin in the Claude marketplace made by Thinh Le, exists for that purpose. Its listing opens with the goal "Make a web app feel responsive," and it names React and Next.js front ends as its intended targets, so a React app falls within its stated scope. The emphasis is on what the user perceives while interacting with the interface, such as whether a click gets a visible answer and what appears while data is still loading. The marketplace page for Smooth UX has an "Add to Claude" link for adding it.